**Q: We already run `BetaRefusalFallbackMiddleware` in the Anthropic Python SDK. Can I just append `BetaAutoResumeMiddleware` to the same middleware list?**

That pairing isn't supported. `BetaAutoResumeMiddleware`, which sends follow-up requests to finish a turn that stopped at `max_tokens`, the server timeout or `pause_turn`, cannot be combined with `BetaRefusalFallbackMiddleware`.

To handle refusals while using auto-resume, switch to the `fallbacks` request param, where it is available. Two behaviors come with that setup. Fallbacks are not tried once a turn resumes, so they don't cover the continued part of a turn. Also, with auto-resume on, a fallback model starts the text again instead of continuing it, which means text before a `fallback` block can be repeated after it.